Mark Greatrex, president of Cox Communications, was asked in Anthropic's June 25, 2026 Q&A what results had convinced the business to keep investing in AI. "We now know we got a 7x ROI on our first year of investment," he said, ROI meaning return on investment. He added that Cox had kept up the pace of AI investment even as a lot of its other discretionary development had been trimmed, and that belief in AI had remained because of the results.